While reviewing a colleague's pull request for a room-booking MCP server, Aiko wants to know what Claude will be told about a date, a whole number, and a value with a default. The function, written with the MCP Python SDK, takes `day: date, hour: int, people: int = 1`.

The SDK turns these inputs and their type hints into the `inputSchema`, the part of the tool definition that lists the values Claude can give the tool:

```json
"inputSchema": {
  "properties": {
    "day": {"format": "date", "type": "string"},
    "hour": {"type": "integer"},
    "people": {"default": 1, "type": "integer"}
  }
}
```

So `day: date` appears as a string in date format, `hour: int` as an integer, and `people: int = 1` as an integer with a default of 1. Aiko can also see a gap: nothing in the `hour` entry says whether 2 p.m. is 2 or 14.